# Anatomy of a first message: Anthropic-added text in a Compliance API transcript

Claude Enterprise organizations read cloud session transcripts through the Compliance API's remote session endpoints. The `user` messages in those transcripts can hold more than a person typed, because in any remote session Anthropic's servers can add text meant for Claude. The transcript drops some of that text and does not always mark what remains.

In Claude Tag and the new projects experience, some of the added text is wrapped in XML-style tags inside a `text` block. This illustrative opening message shows both tags:

```text
<session-context nonce="...">
Project instructions: reply in British English.
</session-context nonce="...">
<system-note></system-note>
Draft the release announcement.
```

**The `<session-context>` tag** carries instructions and context for the session, such as a project's instructions and memory. It usually opens the first `user` message and is sometimes the entire message. The closing tag repeats the `nonce` attribute of the opening tag.

**The `<system-note>` tag** carries a note for Claude, for example how to handle the message or what changed in the session.

**The empty pair** is possible because the transcript can omit part or all of the text between tags that Anthropic added while keeping the tags. No field flags such an omission.

Two conclusions cannot be drawn from this message. An empty pair is not evidence that anything was removed. The tags are also not evidence of authorship, since a person can type either tag into a message. A scan or review therefore reads the text between the tags along with everything else.